**Should I copy our Claude Sonnet 5.5 cache keep-alive logic over to Claude Haiku 5.5?**

Use the general rules for Claude Haiku 5.5 instead. A keep-alive request, which refreshes the 5-minute prompt cache, costs little more than a cache read, and Claude Haiku 5.5 reads at 0.1x the input price. That is twice the 0.05x of Claude Opus 5.5 and Claude Sonnet 5.5, so by list prices each refresh costs double relative to the input price.

Choose the 5-minute default when turns are seconds apart, or when about 60% or more of pauses over 5 minutes also pass an hour. Choose the 1-hour duration when about 1 gap in 20 or more falls between 5 minutes and an hour and few run longer.